**Migration note: moving a raw HTTP script from an API key to an OAuth token**

A curl or httpx script that calls the Claude API with an API key sends it in `x-api-key:`. An OAuth token, such as the one that the `ant` CLI obtains through `ant auth login`, does not go in that header. It belongs on `Authorization: Bearer`, so the migration changes the header itself; pasting the token where the key used to be is not enough.

The converted request looks like this:

```sh
curl https://api.anthropic.com/v1/messages \
  -H "Authorization: Bearer $(ant auth print-credentials --access-token)" \
  -H "anthropic-version: 2026-10-21" \
  -H "content-type: application/json" \
  -d '{"model": "claude-opus-5-6", "max_tokens": 1024, "messages": [{"role": "user", "content": "Hello"}]}'
```

Three points deserve a check during the change.

**The flag.** `--access-token` prints the bare token. Without any flag, `ant auth print-credentials` prints the whole credentials JSON, and a header built from that JSON produces an empty response or an HTTP/2 protocol error.

**The leftover key.** The old `ANTHROPIC_API_KEY` may still be exported in your shell. It does not change what this command prints, because `--access-token` always reads the named profile or the active one. (A profile is a named set of `ant` config and credentials.)

**The beta header.** The request above carries no OAuth beta header, which matches the curl example in Anthropic's docs for `/v1/messages`. The Python and TypeScript SDKs, by contrast, add one whenever they use an OAuth or federation token. If your raw call comes back with a 401, try adding it:

```sh
  -H "anthropic-beta: oauth-2025-04-20" \
```